A backend engineer named Tomás has an idea for improving the Model Context Protocol (MCP). An old bookmark of his describes writing the whole proposal into a GitHub issue, so he opens a blank issue and starts typing.

That route was superseded. SEP-1850, accepted on 2025-11-28, replaced the GitHub Issues-based process for SEPs, which are MCP's proposals, with a workflow built on pull requests. A proposal became a markdown file in the `seps/` directory of the MCP specification repository, and this file-based approach was established as the canonical way to author, review and accept SEPs. Tomás should therefore write his text as a markdown file under `seps/` and submit it in a pull request. An issue remains optional for early discussion, but the authoritative text lives in the file. SEP-1850 is a historical record, so later changes are not shown in it.